### What would a minimal summary indexed documents flow look like with Claude's Python SDK?

*I understand code faster than diagrams.*

Summary indexed documents is an advanced form of retrieval-augmented generation (RAG) with two stages. First, Claude writes a concise summary for every document in your corpus. Second, Claude ranks how relevant each summary is to the query. This sketch takes an existing SDK `client`, a list of document texts and a query:

```python
def ask(client, prompt):
    response = client.messages.create(
        model="claude-opus-5-6",
        max_tokens=16000,
        messages=[{"role": "user", "content": prompt}],
    )
    return next(block.text for block in response.content if block.type == "text")


def rank_documents(client, documents, query):
    summaries = [ask(client, f"Summarize concisely:\n{doc}") for doc in documents]
    listing = "\n".join(f"{i}: {s}" for i, s in enumerate(summaries))
    return ask(client, f"Rank these summaries by relevance to: {query}\n{listing}")
```

The prompts here are illustrative placeholders to adapt to your collection.